**Does Anthropic or the tunnel's setup component hand me a replacement CA? A colleague said it gets generated for us. Our Claude Enterprise MCP tunnel runs on a server certificate we supplied.**

Not in your case. When you supplied the server certificate, you create the replacement certificate authority (CA) yourself, in your own certificate system. Your colleague may be thinking of installs deployed with no certificate supplied, where setup created the CA, and those follow a different procedure.

Two conditions apply to what you create. It has to be a self-signed root CA, and it has to meet all of the tunnel's CA certificate requirements, not just some of them. Check the new CA against those requirements before you add it to the tunnel with an Owner.